# Reading a month of Claude Opus 5.6 usage, line by line

The statement below is for an imagined documentation assistant running on `claude-opus-5-6`. MTok means one million tokens.

| Line | Volume | Rate per MTok | Charge |
| :---- | :---- | :---- | :---- |
| Input | 12 MTok | $4 | $48 |
| Output | 3 MTok | $20 | $60 |
| 5-minute cache write | 2 MTok | $5 | $10 |
| 1-hour cache write | 1 MTok | $8 | $8 |
| Cache read | 40 MTok | $0.20 | $8 |
| Batch input | 10 MTok | $2 | $20 |
| Batch output | 2 MTok | $10 | $20 |
| **Total** | | | **$174** |

**Input and output.** Output has a quarter of the input volume yet costs more, because each output token on Claude Opus 5.6 is priced at five times an input token.

**Cache writes.** Prompt caching stores prompt content for reuse, and storing it carries a premium over the $4 base rate. The 5-minute write adds $1 per MTok, and the 1-hour write doubles the rate.

**Cache reads.** The largest volume produces one of the smallest charges. Those 40 MTok would have cost $160 as regular input.

**Batch lines.** The Batch API halves the input rate and the output rate alike.

The cache read line cannot be reused for another model without checking its percentage. Claude Opus 5.6, Opus 5.5, Sonnet 5.6 and Sonnet 5.5 charge 5% of base input for a read. Claude Fable 5.2, Fable 5.1, Mythos 5.2 and Mythos 5.1 charge 2.5%, and the remaining models charge 10%.